**Blocking a command and telling Claude why**

To stop a tool call in Claude Code from a shell script and give Claude the reason, print the reason to stderr and finish with exit code 2. Claude Code treats that as a denial, blocks the command, and passes the stderr text to Claude.

```bash
COMMAND=$(echo "$INPUT" | jq -er '.tool_input.command // ""') || { echo "Blocked: can't read hook input" >&2; exit 2; }
```

Here `INPUT` holds the JSON read from stdin. A script that only observes should finish with 0, which expresses no decision at all. These meanings apply to a `PreToolUse` command hook that uses nothing but its exit code to signal.